Saying "set us up" is the step that begins plant setup, whichever way Anthropic's manufacturing plugin was loaded. Someone working from a local checkout first runs `claude --plugin-dir .` and says the phrase afterwards. Someone not using a checkout installs the plugin from the Claude plugin directory, where it goes by the name Claude for Manufacturing, and says the phrase once it is installed.